A small studio ships a narrative game whose .NET backend asks Claude for character dialogue. The team took a minor update of the `Anthropic` NuGet package, and one unusual code path began to behave differently while everything else ran as before. The lead assumed that a minor release could never do that and started drafting a bug report.

The policy of the Anthropic C# SDK leaves room for such a change. Although the package generally keeps to Semantic Versioning (SemVer), a minor version may carry backward-incompatible changes that aren't expected to impact the vast majority of users in practice. A project that uses the library in an uncommon way can land in the small group that notices.

Before filing anything, the lead can compare the two versions at https://github.com/anthropics/anthropic-sdk-csharp. For later minor upgrades, the studio's tests should exercise that unusual path along with the common ones.